`{"type": "advisor"}` is not a roster entry on the `multiagent_20261001` type in Claude Managed Agents (beta), and it never goes in `subagents.predefined_agents`. An advisor, a model that the agent consults mid-turn, is configured solely by the block's own `advisor` member. Leaving that member out on create means the advisor is disabled. In Python, with the model ID and roster entries elided:

```python
multiagent={
    "type": "multiagent_20261001",
    "subagents": {"type": "enabled", "predefined_agents": [...]},
    "advisor": {"type": "enabled", "model": ...},
}
```

Advisor models are not available on Amazon Bedrock.